`computer-use` is the MCP server built into the Claude Code CLI that gives Claude control of apps and a view of the screen. It shows up in the `/mcp` list only when the machine runs macOS 14 or later. A Mac on an earlier release doesn't meet this requirement. The macOS version is one condition among several, since the plan, the authentication method and the session type must also qualify.